**Are Claude's Agent Skills covered by zero data retention? I assumed so, since the feature is marked stable.**

No. Agent Skills, the packages of instructions, metadata and optional resources that extend Claude, are not eligible for zero data retention (ZDR). Skill data is retained according to standard policy.

Release status and ZDR eligibility are listed as separate properties of the feature. Agent Skills have the status stable, and they also have the ZDR eligibility not-eligible, so the first does not imply anything about the second. When you work out how Skill data is handled, the standard retention policy is the one that applies.